**Q: Does `claude/code_review` in Claude Approvals fail whenever Code Review reports any finding at all?**

Only Important findings decide it. `claude/code_review` is a prebuilt classifier that tells a Claude Approvals rule whether Code Review passed, and it gives one of two answers:

- `pass`: a review finished with no Important finding open.
- `fail`: a review finished with an Important finding open.

To make a rule in `.claude/approvals.yml` depend on the result, write the classifier's name in a condition:

```yaml
if: "claude/code_review = pass"
```

That condition is true while the classifier's answer is `pass`. Claude Approvals is in public beta for organizations on Team and Enterprise plans.